Zod is the library that Anthropic's mcp-builder skill uses for runtime type validation of tool inputs in its Node/TypeScript MCP (Model Context Protocol) server guide, kept in the anthropics/skills repository. A schema is a `z.object({...})` whose fields chain validators, and a validator can take a custom error message. The guide covers v1 of `@modelcontextprotocol/sdk` and is meant only for projects that already depend on v1; new servers should follow the v2 guide.

```typescript
import { z } from "zod";

const CreateUserSchema = z.object({
  name: z.string()
    .min(1, "Name is required")
    .max(100, "Name must not exceed 100 characters"),
  email: z.string()
    .email("Invalid email format"),
  age: z.number()
    .int("Age must be a whole number")
    .min(0, "Age cannot be negative")
    .max(150, "Age cannot be greater than 150")
}).strict();
```